Checking a stated growth figure depends on the span it covers. For a single year, subtract the prior year from the current year, divide by the prior year and multiply by 100. For a longer span known only by its endpoints, divide the end value by the start value, raise the result to the power 1/n, with n as the number of years, and subtract 1 to get the compound annual growth rate. Both methods, year-over-year growth and CAGR from endpoints, are listed in the pitch-deck skill's `calculation-standards.md`, within the Pitch Agent plugin of anthropics/financial-services.